A shared spreadsheet is how a wedding-planning app tracks the bulk jobs it sends to Claude. Developers paste in each job's identifier by hand, and last Tuesday's vendor-summary run never got a row.

The spreadsheet isn't needed for recovery, because the Message Batches API has a list endpoint covering all Message Batches (sets of asynchronously processed Messages requests) in your Workspace. It is also a way to find a batch's `id` when the creation response wasn't saved.

The endpoint paginates its results. With the Python SDK, iterating over the call pulls in additional pages as they are needed, so no paging code is required:

```python
import anthropic

client = anthropic.Anthropic()

for message_batch in client.messages.batches.list(limit=20):
    print(message_batch)
```

The printed batches include `id` and `created_at`, which is enough to spot Tuesday's run.